**Q: Can I attach example calls to any tool I give Claude, including the computer use toolset?**

Only some kinds of tool support them. Tool use examples, set through the `input_examples` field on a `tools` entry in the Claude API, work on user-defined tools (the ones you describe with a name, description and `input_schema`) and on Anthropic-defined client tools. They don't work on server tools, and they don't work on the computer use or browser use toolsets.

Computer use is a client-side tool, in that your application provides the environment and executes the actions, but its toolset is still excluded. If a request mixes your own `get_weather` tool with the computer toolset, put `input_examples` on `get_weather` and leave the toolset entry without it.